A marketing manager has a spring campaign ready, with a customer quote, a creator's video script, a dramatic success story and a one-month free offer. She wants to know which pieces carry extra rules about what readers must be told.

The marketing-claims-review skill, part of the product-legal plugin in Anthropic's claude-for-legal GitHub repository, names four "disclosure overlays". These are fact patterns that put marketing copy inside an additional disclosure regime:

- testimonials or reviews
- influencer content
- "results may vary" or atypical results
- free trial, auto-renewal or negative option offers

All four may apply to her campaign. She can start the review by pasting the copy after the command:

```
/product-legal:marketing-claims-review
[paste landing page copy]
```

The skill tells Claude to research the current requirements for each pattern that applies. The result is a draft for attorney review, not a legal conclusion.